Customers whose Claude Platform organization is billed directly by Anthropic can have their Claude usage inside a partner product charged by Anthropic too. They do so by linking that organization within the product. The arrangement is called linked billing, a beta feature, and Tessera AI, the enterprise transformation platform listed on the Claude Marketplace, supports it.